**Two machines, two reactions to a launch crash**

Ingrid looks after the workstations in a university lab. On one, Claude Code crashed at launch and the next session opened in a plainer display with a warning. On another, with an older install, each relaunch after a crash went straight back to the same full-window display.

The version explains it. The full-window display is fullscreen rendering, a research preview mode of the Claude Code CLI, and the plainer one is the classic renderer. Before v2.1.236, Claude Code kept starting sessions in fullscreen rendering after a failed start. From v2.1.236 on, a fullscreen session that crashes before it has started successfully causes the next session to open in the classic renderer.

To get the fallback on the older workstation, Ingrid needs Claude Code v2.1.236 or later there.